Pull requests pile up faster than Adaeze, the only senior reviewer at a small startup, can read them. She would like an automated first look at each one and an easy way to get the flagged problems fixed.

Code Review, listed as a research preview in Delba de Oliveira's July 22, 2026 Claude Code article, is a managed multi-agent service that runs an automated review pass on PRs in the repos where it is enabled. Adaeze would enable it for the repositories she cares about.

Each finding can then be handled in one of two ways. A developer can fix it manually and push. Or the developer can close the loop by commenting `@claude` on the finding. That second route has a condition: GitHub Actions must already be set up and configured. Until her team has done that, the manual fix is the route available.